Split metadata follows an order: route the authorization server through the Claude Enterprise MCP tunnel, then edit two OAuth documents. One belongs to the authorization server, at `/.well-known/oauth-authorization-server`, or at `/.well-known/openid-configuration` if that is all it publishes. The other is the MCP server's `/.well-known/oauth-protected-resource`, where `authorization_servers` repeats the new `issuer` exactly:

```json
{
  "resource": "https://docs.abc123.tunnel.anthropic.com/mcp",
  "authorization_servers": ["https://auth.abc123.tunnel.anthropic.com"]
}
```

For an `issuer` with a path like `/realms/example`, edit `/.well-known/oauth-authorization-server/realms/example` and add the path to `authorization_servers`.